A board-game rules assistant answers tricky edge cases well after weeks of prompt tuning on Claude. To trim the bill, its developer turns down how much the model thinks, assumes the wording will work as before, and prepares to deploy.

That assumption is untested. The winning prompt was selected at the earlier effort setting, and the direct interaction between prompt and effort has not been measured. A prompt tuned under rich thinking may not hold at lower effort.

An eval-driven cost-reduction search insures against this in its last step. Effort is re-sampled around the chosen point at n>=3, and that run serves as the pre-registered confirm of model, prompt and effort together, on held-out cases if any exist. Because the top-level effort shapes the rendered prompt on the Messages API, the developer should also re-check cache health after the change, including that `cache_read_input_tokens` is nonzero.